**Trying to be strict: I want `rails` preinstalled but only `rubygems.org` reachable. Can I allowlist that one registry and skip the broad flag?**

No. In Claude Managed Agents (beta), a `limited` environment that specifies `packages` must have `allow_package_managers` set to `true`. The flag defaults to `false`, and at that value the API rejects the request with a 400 error, even when `allowed_hosts` already names the registry hosts. This Python request is accepted:

```python
environment = client.beta.environments.create(
    name="rails-app",
    config={
        "type": "cloud",
        "packages": {"gem": ["rails:7.1.0"]},
        "networking": {"type": "limited", "allow_package_managers": True},
    },
)
```

The flag opens a whole set of public registries and code hosts, so if the agent processes untrusted input, a prompt injection could use them to copy files out.